Reviewing a pull request for a hotel concierge chatbot, a senior engineer stops at the deployment role's permissions. The policy targets `"Resource": "*"`, and he wonders whether the pipeline can now make model calls too.

It cannot. The change follows the example provisioning-automation IAM policy for Claude Platform on AWS, which allows exactly five actions under the `aws-external-anthropic:` prefix: `CreateWorkspace`, `GetWorkspace`, `ListWorkspaces`, `UpdateWorkspace` and `ArchiveWorkspace`. The role can therefore create, read, list, update and archive workspaces. No inference permission, such as `CreateInference` or `CreateBatchInference`, is on the list.

The wildcard sits on the resource, not on the actions. It is required because `CreateWorkspace` and `ListWorkspaces` are account-scoped operations. Swapping `"*"` for the ARN of one workspace would have no effect on those two actions, so the pipeline would not get them.